**Where a move to Claude Fable 5.2 begins**

A team switching to Claude Fable 5.2 first needs to learn how much thinking suits its tasks, since the amount of thinking at a given level can differ between Claude models. The recommended opening move is to compare three levels on the team's own evals. Start by explicitly choosing `high`, and afterward repeat the evals at `medium` and at `xhigh`. These levels are values of the Claude API's `effort` setting.